For a former employee alleged to have breached confidentiality, non-solicit, non-compete or IP assignment obligations, Anthropic's claude-for-legal repository outlines a letter that describes the employment relationship, cites the agreement and sets out the specific conduct. It demands that the person cease, return property or IP and confirm compliance, and warns of litigation, injunctive relief and any fee-shifting the agreement contains. An informal resolution may be offered when that is strategically appropriate, and a preservation demand and signature block come last. In the litigation-legal plugin, this is the `/demand-draft` skill's employment separation demand skeleton, a fallback for cases without a seed doc.